An immigration clinic professor finds that the tool escalates matters to her sooner than she would like, and she doesn't want to repeat the whole setup. The cold-start-interview skill in Anthropic's claude-for-legal legal-clinic plugin tells Claude to close setup by explaining that the practice profile, the clinic's stored configuration, improves with use. An output that feels off usually points to a position worth tuning, and the output indicates which one. She can simply say "change my escalation threshold to Y" or "update my playbook to prefer X," and the relevant skill writes the change. The skill's closing note says ten minutes of setup produces a working profile, while a month of use produces "one that reads like you wrote it yourself."